**Prompt cache and edits to conversation history**

The prompt cache on the Claude API restarts from the point of change whenever an earlier turn of a conversation is edited. On recent models that support preserved thinking, such an edit can also cause the request to be rejected. To keep cached content usable, only add to the end of `messages`; if new system-level instructions are needed partway through, add them as a mid-conversation system message. In Python, an append-only history looks like:

```python
history.append({"role": "assistant", "content": response.content})  # thinking blocks included
history.append({"role": "user", "content": next_question})
```